**Managing Information Barrier policies through the Zoom API**

Creating, fetching by ID, listing, updating and removing an Information Barrier policy in Zoom are five calls, and each has its own granular OAuth scope. In that order, the scopes are:

```
information_barrier:write:policy
information_barrier:read:policy
information_barrier:read:list_policies
information_barrier:update:policy
information_barrier:delete:policy
```

A complete scope ends in `:admin` or `:master`, for example `information_barrier:delete:policy:master`. The mapping is found in the Information Barriers table under Zoom Account in `granular-scopes.md`, the scopes reference of the partner-built Zoom plugin in Anthropic's knowledge-work-plugins repository.